A developer designing a tracker's data model asks how deeply work items should nest when someone breaks a job into small steps. The Canopy build plan, the specification for a JIRA-like project management app in Anthropic's archived `riv2025-long-horizon-coding-agent-demo` repository, settles this in its definition of the subtask, one of its five issue types.

A subtask is a breakdown of a parent issue, and that parent is a story, a task or a bug. Completion is simple and checkbox-style, and each subtask contributes to its parent's progress. Nesting stops at that level, since the plan states "No sub-tasks of sub-tasks". A bug could therefore be split into several subtasks, but none of those could be split again.